**Change request: add bucket alerts to our existing endpoint**

*Background.* Our organization webhook endpoint (beta, Claude API) receives encryption key events. We also use customer-owned storage, where Anthropic checks our buckets daily, and we want those events on the same URL.

*Change.* Send `POST /v1/organizations/webhooks/{webhook_endpoint_id}` with `anthropic-beta: webhooks-2026-10-07`:

```json
{
  "enabled_events": [
    "external_key.failed",
    "external_key.recovered",
    "external_storage.failed",
    "external_storage.recovered"
  ]
}
```

All four types appear because `enabled_events` in an update becomes the entire list; omitting the key events would unsubscribe us from them. An empty list would not clear anything, since the endpoint keeps what it had. The request could also alter `url`, `name`, `description`, or `state`, which stay as they are here.

*Alternative.* Both event groups can be managed in the Claude Console, on the Organization tab of the Webhooks page at platform.claude.com/settings/webhooks, by a person with the `admin` organization role. That tab reveals the signing secret just once, on creation or replacement.

*Follow-up.* First adding event types to an endpoint calls for a catch-up on missed events. We confirm that `state` is `enabled`, list our buckets, and examine every bucket that the daily check covers:

- `status.healthy` is `false`: respond as for a storage event, starting by telling our Anthropic account team at once.
- `status.last_checked_at` is older than 2 days: tell the account team.

*Ongoing.* The catch-up covers every event group we use, so keys are included. It repeats at a regular interval such as daily, after any endpoint outage, and after the endpoint is turned back on.